**Extra files that help: testing and iterating before the final output**

Better results in agentic coding can come from trying things out first. To test and iterate ahead of saving a finished answer, Claude's latest models (Anthropic's guidance covers Claude 4.6 and later) might write additional files along the way, particularly on code tasks and especially as Python scripts. A developer who spots such a script in the project may be looking at an intermediate step in Claude's work and not a deliverable. Anthropic describes files used in this way as a "temporary scratchpad."